The Webflow SEO & Lead Generation – Automations.app plugin, listed in the Claude marketplace on claude.com, names six areas of a Webflow site that it reviews. They are CMS (content management system) page templates, indexing, redirects, mobile performance, forms and tracking. This review belongs to the plugin's audit of a Webflow URL for gaps in SEO (search engine optimization) or lead capture.